**ankra-ai-agents**

`ankra-ai-agents` is an agent skill in the Ankra plugin for Claude, the marketplace plugin for operating Kubernetes with Ankra. The skill is for running and governing Ankra's AI agents. Part of that work is choosing the model provider and catalogue, and the options it covers are Ankra, Anthropic, OpenRouter, or an OpenAI-compatible endpoint such as LiteLLM or vLLM.